Access Transparency triggers differ by platform. The feature records Anthropic personnel access to the data it covers, applies one workspace at a time and can't be turned off once on. Turning on Enterprise Frontier Safeguards (EFS, beta) or attaching a customer-managed key triggers it on Claude Platform, Claude Platform on AWS and Claude Models on Google Cloud (Anthropic managed). Claude Platform and Claude Models on Google Cloud (Anthropic managed) add a third trigger: turning off Anthropic Human Review, which an Organization Admin can do after the EFS terms are accepted.